`tools.mcp_toolset` is a nested schema of the `anthropic_beta_bedrock_agent` data source, which reads a Managed Agents agent on Amazon Bedrock through the Anthropic Terraform provider (public beta). It has three read-only attributes. `mcp_server_name` is a String, `configs` is an Attributes List, and `default_config` is of type Attributes. The last of these holds the resolved default configuration for all tools from an MCP server.

```text
tools.mcp_toolset
  configs          (Attributes List)
  default_config   (Attributes)
  mcp_server_name  (String)
```